# Questions and answers before a first MCP tunnel

**Can any Claude Platform organization use MCP tunnels today?**
The feature, which routes agent traffic to MCP servers in a private network, is a research preview. You request access at https://claude.com/form/mcp-tunnels before trying it.

**Does the same guidance apply to Claude Enterprise?**
Claude Enterprise is covered separately, under "MCP tunnels in Claude Enterprise". The answers here concern tunnels managed in the Claude Console.

**Is the tunnel name optional?**
No. The **Create tunnel** dialog requires one. It is worth choosing a recognizable name, since it identifies the tunnel in three places: the tunnel list, the detail page and the agent MCP server picker.

**Do I enter my own hostname for the tunnel?**
You do not. A domain is assigned automatically, in the form `abcd1234.tunnel.anthropic.com`, and it is displayed on the detail page together with the `tnl_...` tunnel ID.

**The tunnel shows in my list. Is it live?**
Not on that evidence alone. Creation sets up no connectivity. The tunnel stack, which you deploy inside your network with Helm or Docker Compose, has to dial in with the tunnel token, and the tunnel needs a registered CA certificate.

**A developer on my team can see the tunnel but cannot rotate its token. Is something broken?**
That is the expected behavior. The developer role is view-only for tunnels. Token rotation needs the admin role, as do certificate management and creating or archiving tunnels.

**Which workspace will the tunnel be in?**
It belongs to the one selected in the Console's sidebar workspace picker when you create it, so check the picker before clicking **New tunnel**.